**Can a missing month be filled in afterward?**

A developer at a game studio is rewriting the job that copies Claude activity into a data warehouse. The rewrite will take a month. His plan is to switch off recording in the meantime, then switch it on and backfill the month in one large import.

That plan fails with the Compliance API. Activity and transcripts that aren't captured while the Compliance API is off can't be recovered later. New events in the Activity Feed, the organization-wide stream of activity events, aren't recorded during that time. For Claude Enterprise organizations, local session transcript content isn't captured either. Turning the **Compliance API** toggle back on resumes recording and capture from that point, so the month stays empty permanently.

To keep the month's data, he should leave the Compliance API on and pause only his own import job.